Marcus, a backend engineer, has one hour to spare and wants to know whether a talk on AI costs will begin with things he can change in his own requests or spend the whole time on company-wide policy. He writes code that calls a model and would like to hear about that part early.

The webinar "Claude in Microsoft Foundry: control the cost, prove the value," scheduled by Anthropic for November 12, 2026, was planned in that order. It was to start with the choices on each Claude API call that lower cost. After that, it was to show how Microsoft Foundry and Claude work together to keep spend visible, predictable, and under the customer's control. For Marcus, the per-call material comes first, and the organization-wide controls follow.